A developer cannot assume that a given Model Context Protocol (MCP) extension is available in the library they use, since a library can conform to the protocol without implementing any extension at all. The choice belongs entirely to the people who maintain it, and any extensions they do support should be named in their documentation. This rule of optional, maintainer-chosen support governs extension implementation in MCP SDKs.